**`getWebinarBranding` and the webinar branding endpoints**

`getWebinarBranding` returns a webinar's session branding in the Zoom Meetings API. Beneath the same path are three branding elements: name tags, virtual backgrounds and wallpaper. Name tags are created, updated and deleted; virtual backgrounds are uploaded, set as default and deleted; wallpaper is uploaded and deleted. The Zoom plugin in Anthropic's knowledge-work-plugins repository lists them like this.

```
GET    /webinars/{webinarId}/branding
POST   /webinars/{webinarId}/branding/name_tags
DELETE /webinars/{webinarId}/branding/name_tags
PATCH  /webinars/{webinarId}/branding/name_tags/{nameTagId}
POST   /webinars/{webinarId}/branding/virtual_backgrounds
PATCH  /webinars/{webinarId}/branding/virtual_backgrounds
DELETE /webinars/{webinarId}/branding/virtual_backgrounds
POST   /webinars/{webinarId}/branding/wallpaper
DELETE /webinars/{webinarId}/branding/wallpaper
```